**Is dreaming just deduplication?**

Merging duplicates is one of three results. A dream in Claude Managed Agents (a research preview feature on the Claude API) reads an existing memory store together with transcripts of past sessions and produces a new, reorganized memory store. In that new store:

- duplicate entries are merged,
- entries that have gone stale or been contradicted are replaced with the latest value,
- new insights are surfaced.

Suppose the store says a project deploys on Fridays and a later session shows that the team moved to Tuesdays. The outdated Friday entry is the kind that a dream replaces with the newer value. Since Claude reads the transcripts as well as the store, the output can also contain insights that the agent never wrote down.